Omar, a retired bus driver, heard his daughter talking aloud with Claude on her phone and assumed it was a paid extra. He does not pay for Claude, and he mostly sits at an older desktop computer, so he figured spoken conversations were out of reach.

They are not. Voice mode, Claude's feature for talking and hearing Claude talk back, is available on every plan. It is built first for phones, on iOS and Android, and it is also available on the web and in the desktop app, so Omar can use it from his computer.

Two things in voice mode do depend on the plan. The more capable models and the tool connections, which let Claude pull from connected apps such as email and calendar, are included only on paid plans.